**Routines set up in a Claude Tag direct message**

A routine is a scheduled or run-once task that Claude carries out in Slack through Claude Tag. When a member creates one in a one-to-one direct message, it belongs to that member's Claude account. The member can delete it by asking Claude in the same direct message. Removing the member from the Claude organization turns such routines off. Disconnecting the Slack workspace does not delete them.